**`userConfig` in a Claude Code plugin manifest**

`userConfig` is the key in a Claude Code plugin's `plugin.json` that declares the values Claude Code prompts the user for. Each option is listed under its own name. The following option, `api_token`, is a string with a title and a description, and it is marked as sensitive:

```json
"userConfig": {
  "api_token": {
    "type": "string",
    "title": "API token",
    "description": "Token for the deployment API",
    "sensitive": true
  }
}
```

An option is a strict object, so a key that Claude Code doesn't recognize inside it stops the plugin from loading.